"Failed to call tool" is one error that a tool in Claude's Microsoft 365 connector can produce after a Microsoft Entra administrator revokes a Microsoft permission the tool needs. On Team and Enterprise plans, the way to keep Claude from trying that tool is to also set it to **Blocked** in Claude. That limit is set per tool from the **Microsoft 365** row under **Organization settings > Connectors**, and it means Claude can't use the tool through this connector for any member.